A volunteer coordinator at a community nonprofit is tired of writing up her recurring Google Meet calls. She would like Claude to show up and handle the notes, and she asks whether there is anything to do first.

There is one step Anthropic asks for. Its November 12, 2026 announcement of the Claude Meetings beta, for Claude Team and Enterprise plans, says: "Before you add Claude or turn on auto-join, make sure everyone on your calls is okay with being transcribed." The instruction covers both cases, adding Claude to a call and turning on the auto-join option. Claude joins as a visible participant and writes the notes and action items, but the check on transcription comes beforehand. She should ask the people on her calls, confirm they are fine with it, and only then add Claude or enable auto-join.